**Getting Claude's output onto the clipboard under sandboxing**

With sandboxing enabled in Claude Code, having Claude pipe text to `pbcopy`, `xclip`, or `wl-copy` can leave the clipboard untouched. A two-step method avoids the problem. Have Claude include the text directly in its reply, then type `/copy` at the prompt. The clipboard write comes from Claude Code's own process instead of a sandboxed Bash command, which is why the sandbox has no effect on it.